**Q: We have offices in several countries. My understanding is that the policy-starter skill in Anthropic's claude-for-legal repository doesn't pick one country's guidance but uses all the relevant ones and points out the differences. Have I got that right?**

Yes. For a multi-jurisdiction organization, this skill in the ai-governance-legal plugin tells Claude to use all applicable model policy sources when drafting the AI usage policy and to note where they diverge. The skill gives three examples of such divergence: it says that the EU requires human oversight documentation that the US doesn't, that Australia focuses on voluntary ethics frameworks, and that Singapore focuses on sectoral regulation. Its jurisdiction table lists separate sources for the US, UK, EU, Australia, Singapore and Canada.